Gamma's A/B test of Claude 3 Haiku compared the model with the language model solution that the AI-powered presentation platform had been using. In that test, positive feedback for advanced use cases increased 30%, according to Anthropic's customer story. Advanced use cases included tasks such as turning a long document into a presentation. Under Gamma's initial models, user feedback on such work had been about 50% positive and 50% negative.